**Budgeting for prompt wizardry**

A startup making a meal-delivery support bot compares two options: a language model that has had only its initial training on raw text, and Claude. The founder wonders why an advisor warned that the first choice would demand far more prompt-writing skill.

That initial training is pretraining, in which an autoregressive model learns to predict the next word of a document. A model that stops there is not inherently good at answering questions or following instructions, the core jobs of a support bot. Drawing out the wanted behavior often requires deep skill in prompt engineering.

Fine-tuning (further training on additional data) and RLHF (reinforcement learning from human feedback) refine pretrained models and make them more useful across a wide range of tasks. Claude is based on a large language model that has already been fine-tuned and trained using RLHF.